ListThreadEvents and StreamThreadEvents are the two Claude Managed Agents (beta) operations for reading the events of one session thread, a per-subagent event stream in a multiagent session. ListThreadEvents returns the thread's past events in paginated form. StreamThreadEvents streams that one thread over server-sent events (SSE).

```
GET /v1/sessions/{session_id}/threads/{thread_id}/events
GET /v1/sessions/{session_id}/threads/{thread_id}/stream
```

The first line above is ListThreadEvents and the second is StreamThreadEvents.